**Cloud code execution and file creation** and **Chat and Cowork unified** are two settings that an Owner turns on, in that order, when setting up Claude Science (beta) in a HIPAA organization. Both are in **Organization settings > Capabilities**. The Owner waits at least an hour after the unified HIPAA configuration is applied before turning them on. **Chat and Cowork unified** goes to everyone with a User, Admin or Owner role, so the organization should decide beforehand who should get it.